One call to Set Workspace Rate Limits, in Claude Platform's Rate Limits API, sets or clears a workspace's overrides for a single rate limit group. The group is named by `rate_limit_id`. Take that value from the top-level `id` of the matching entry in the organization endpoint's response, and not from the `id` nested inside `group`, which begins with `rlg_`. The change takes effect within about an hour. Setting workspace rate limits is not available on Claude Platform on AWS.